A developer at a logistics firm built a Model Context Protocol (MCP) server with an optional add-on feature, then connected it to the team's in-house agent. The connection works, but the add-on never comes into play, and he suspects a bug in his server.

The explanation may be negotiation. MCP extensions are always opt-in: a client uses an extension only when both the client and the server declare support for it in the `extensions` field of their capabilities. A declaration from one side alone is not enough. He checks both ends. The client declares support in the `extensions` field of the `io.modelcontextprotocol/clientCapabilities` it sends in each request's `_meta`, and it reads the server's `extensions` from the `server/discover` response. If either declaration is missing, the extension stays unused.